A QA tester remembers someone mentioning a timeout in a comment weeks ago but cannot recall which ticket held it. The Canopy specification in Anthropic's archived riv2025-long-horizon-coding-agent-demo repository, file `prompts/canopy/BUILD_PLAN.md`, covers this with full-text search using the MiniSearch library, which looks across issue summaries, descriptions and comments.

For more precise questions, the plan defines a JQL-like query language, with conditions such as these joined by AND, OR or NOT:

```
type = Bug AND text ~ "search term"
```

Queries can filter by project, type, status, priority, assignee, labels and more. A useful filter can be saved for reuse and shared by exporting it, and a recent-searches history keeps earlier lookups within reach. The tester would search the word from the comment, add a type condition to narrow the results, and save the filter for the next test round.